**Q: I've been routing tickets on the assumption that `access_transparency_not_approved` always means an EFS workspace. Is that safe?**

No. A platform that offers Enterprise Frontier Safeguards (EFS) to its customers can get `access_transparency_not_approved` from two places: a workspace with EFS on and its workspace without EFS. The code alone doesn't tell you which one refused the request, so route by workspace.

For a workspace with EFS on, check the usual causes of a 400 approval error: no approved user profile ID, your own request, or a `storage` or `human_review_exemption` feature that is still `inactive`.

For refused requests in the workspace without EFS, follow the rules for customers without EFS instead.